**Q: Caylent Accelerate results for healthcare IT and data services customers?**

Anthropic's case study on Caylent gives a figure for each. Caylent Accelerate, the consultancy's agentic delivery system that runs specialized Claude agents through the Claude Agent SDK, completed a database migration 73% faster at a healthcare IT provider. At a data services firm, the migration was 75.7% faster, and it saved 2,374 engineering hours. The hours-saved number belongs to the data services firm alone. Neither customer is named. Both results fall inside the range of 58% to 82% faster that the case study reports across four customer engagements beyond the flagship one.